**My Claude agent sends emails and deletes files. How can I run an eval on it without it actually doing those things?**

Stub those tools, meaning replace them with stand-ins that don't perform the action. Stubbing is right when a flow can't run safely or reproducibly, which covers two cases: tools with real-world side effects (sending emails, writing to databases, deleting files) and tools that depend on live external state that has since changed. Yours falls in the first case.

You can optionally have the stubs replay canned tool results. Since no email goes out and no file disappears, grade the model's tool calls and its response text instead of the downstream effect. Wherever a flow can run safely and reproducibly, keep measuring real outcomes through the real entry point.